# Troubleshooting a custom status line in Claude Code

The status line is the bar at the bottom of Claude Code that shows the output of a script named in the `statusLine` setting. These entries cover surprises after setting one up.

**My hand-written script produces no status line.** Check the setup steps in order. The script has to be saved, for example at `~/.claude/statusline.sh`. It has to be executable so that the shell can run it:

```bash
chmod +x ~/.claude/statusline.sh
```

And the `command` value inside `statusLine` has to point to it. Claude Code picks up settings changes automatically, so saving the settings file is enough to make the script run.

**The `? for shortcuts` hint has disappeared.** This is expected behavior. With a custom status line configured, Claude Code stops showing some footer hints, among them `? for shortcuts` and the voice dictation hint `hold space to speak`. The built-in footer badges are not replaced: the status line gets a separate row above them.

**The vim mode appears twice.** Your script prints `vim.mode` while Claude Code still shows its own `-- INSERT --` text under the prompt. Turn off the built-in text with the optional `hideVimModeIndicator` field:

```json
{
  "statusLine": {
    "type": "command",
    "command": "~/.claude/statusline.sh",
    "hideVimModeIndicator": true
  }
}
```

**I want the status line gone.** Ask the `/statusline` command to remove it. Wordings such as `/statusline delete`, `/statusline clear` and `/statusline remove it` all serve. The manual route is to open your settings.json and delete the `statusLine` field.